**`disableDesktopLocalSessions` is `true` in Claude Code's managed settings. If I set it to `false` in the Claude Desktop config, do local sessions come back?**

They don't. `disableDesktopLocalSessions` turns off Claude Desktop Code sessions that run on the device, and when the key is set in both Claude Desktop's configuration and Claude Code's managed settings, `true` in either one is enough to turn them off. It works the same in reverse: `true` in the Claude Desktop configuration keeps local sessions off even if Claude Code's managed settings say `false`. To give users local Code sessions again, check both places and make sure that neither one has the key set to `true`.